**What `openssl` generates in a Kubernetes install of self-hosted Claude Managed Agents**

`openssl` is called four times during the install, and each output has a fixed destination.

| Command | Produces | Destination |
|---|---|---|
| `openssl rand -hex 32` | Password for the PostgreSQL login role `cma_server`, which owns the database `cma_server` | `PGPASSWORD` in Secret `cma-server-db` |
| `openssl rand -hex 32` | The value of `CMA_SERVER__API_KEY` | Secret `cma-server-keys` |
| `openssl rand -base64 32` | The value of `CMA_STORE__CREDENTIALS_ENCRYPTION_KEY` | Secret `cma-server-keys` |
| `openssl req -x509` | Certificate that the dispatcher serves and the sandboxes trust | TLS Secret `cma-dispatcher-tls`, plus `ca.crt` in ConfigMap `cma-dispatcher-ca` |

The three random values end up in the namespace `cma-server`. They reach `kubectl` through a heredoc on standard input:

```bash
ENCRYPTION_KEY=$(openssl rand -base64 32)
kubectl -n cma-server create secret generic cma-server-keys --from-env-file=/dev/stdin <<EOF
CMA_SERVER__API_KEY=$(openssl rand -hex 32)
CMA_STORE__CREDENTIALS_ENCRYPTION_KEY=$ENCRYPTION_KEY
EOF
```

Print the base64 value with `echo "$ENCRYPTION_KEY"` and store a copy outside the cluster. The server encrypts its stored credentials with it, and a restored database needs it. The database password starts in the file `secrets.env` and remains available in its Secret after that file is deleted.

The certificate belongs to the namespace `cma`, where the dispatcher assigns each session a sandbox pod. It is generated under `umask 077` with an EC P-384 key and `-days 825`, for the names `cma-dispatcher.cma.svc` and `cma-dispatcher.cma.svc.cluster.local`. The local `tls.key` is deleted once both objects are applied.

Each of the two namespaces is labeled `pod-security.kubernetes.io/enforce=restricted` and `pod-security.kubernetes.io/enforce-version=latest` right after it is created.